Watching `slab/` or `safeguards-data/slab/` is the way to detect that a customer-owned Amazon S3 bucket in Enterprise Frontier Safeguards (beta) has stopped working. While you send requests, look for new objects arriving under those paths. The Admin API fields `healthy` (did the latest check pass) and `last_checked_at` (when it ran) shouldn't be your only signal, because they keep their earlier values when Anthropic's daily check reaches no result.